A developer of a fitness-coaching chat on Claude Opus 5.5 ran an ordinary text diff on consecutive request bodies and got many hits. One tool field appears only sometimes, at its default value. A single turn is occasionally sent as several messages. He cannot tell which hits threaten Claude's earlier reasoning.

For preserved thinking, the Opus 5.5 behavior that binds `thinking` blocks to the preceding conversation, the migration script `prefix_diff.py` is the better instrument, since its content comparison skips what the Claude API skips. It passes over the thinking blocks themselves and some smaller cases listed in the script's header, including a tool field left at its default and one turn split across messages.

Thinking blocks still get a check of their own: a gap or reorder in their sequence is printed as `CHAIN-BREAK`.